Answering a cease-and-desist letter takes time for drafting, review and approval, so the recipient has to decide what to do before the date the sender names. Working backward from that stated date by enough time for those three tasks typically gives the date on which a decision is due. In Anthropic's claude-for-legal repository, the ip-legal plugin's `/ip-legal:cease-desist` skill calls this the internal decision deadline, and its receive mode tells Claude to put a calendar flag on it.